`/init` is a Claude Code command that you run once per repo. Claude reads the project structure and writes a `CLAUDE.md` file containing the build commands, architecture, and conventions. Every future session in that repo starts from `CLAUDE.md` automatically, so details such as "we use pnpm, not npm" no longer need repeating. Open the repo, run `claude`, and type:

```
/init
```